**Why the token count doesn't match the text**

Svetlana handles finance for a small translation startup. She estimates costs by counting the words in prompts and replies, and her numbers never agree with what the engineers log. One blank reply even showed output usage above zero.

Anthropic's API bills and rate-limits by token counts, and the Claude Messages API (POST `/v1/messages`) reports them in each response's `usage` object. These counts do not match the visible request or response content one-to-one. The API transforms a request into a format suitable for the model, and the model's output goes through a parsing stage before it becomes the API response. As a result, `output_tokens` is non-zero even when Claude returns an empty string.

The blank reply is therefore not an error in the count. Svetlana should base her tracking on the values in `usage`, not on the visible text.